Amazon Bedrock model access is decided per model: each Claude model has its own access criteria. For Claude in Amazon Bedrock, six models are open to every Amazon Bedrock customer: Claude Fable 5.1, Claude Fable 5, Claude Opus 4.8, Claude Sonnet 5, Claude Opus 4.7 and Claude Haiku 4.5. The criteria for any model outside that list appear in the AWS console, on the Amazon Bedrock model access page.